Placing a softphone pane inside a CRM, dialing from a table of accounts or contacts, and running a call disposition workflow are three high-level Zoom Phone scenarios. The pane relies on Smart Embed (iframe and postMessage) plus contact search/match callbacks, the table dials via `zp-make-call`, and disposition pairs a custom notes page with `zp-save-log-event`. All three are listed in the Zoom plugin's `build-zoom-phone-integration` skill in Anthropic's knowledge-work-plugins repository.